A product counsel who wants early notice of launches likely to need legal review in the next few weeks can get it as a weekly memo: what's coming, what needs legal attention, and what triggered a flag. That radar memo is built from a scheduled scan of the product team's Jira, Linear or Asana tracker, with every launch sorted against the counsel's own risk calibration. The Claude Managed Agent template that does this is Launch Radar, slug `launch-radar`, published by Anthropic in the anthropics/claude-for-legal repository on GitHub.